**One failure, several signals: schema enforcement on Claude Opus 5.6 and Claude Sonnet 5.6**

Structured outputs hold Claude's response to a JSON schema, either for the reply itself (`output_config.format`) or for tool inputs (`strict: true`). On Claude Opus 5.6 and Claude Sonnet 5.6, a request can end without the output ever matching that schema. How the application learns of this depends on where and how the request was sent.

| Where the request ran | Signal |
|---|---|
| Claude API, ordinary request | HTTP 200 with `stop_reason: "schema_enforcement_failed"`, billed |
| Batches API | The result is marked `succeeded` and carries the same stop reason |
| Amazon Bedrock, not streamed | HTTP 400 |
| Amazon Bedrock, streamed | An `error` event |
| Message thread, streamed, after part of the tool call has been sent | An `error` event |

The first two rows hide the problem. An SDK neither raises an API error nor retries, so only code that reads `stop_reason` notices. The last three rows mislead in the opposite direction: they resemble a malformed request, yet the request is valid and should be handled as though the stop reason had arrived.

One handler can therefore serve every row. It drops the whole response, because `content` can be empty and the JSON can break off partway, and it executes none of the tool calls that the response contains. A second attempt with the same request can succeed. On a message thread, that attempt has to go out as a new thread. Server tools can run again during any resend, so their work may be done twice.